**Q: Is `hit_ratio` in Claude Code's status line the share of requests that hit the cache? And is it a percentage?**

Neither. `prompt_cache.hit_ratio` is measured in tokens, not requests, and it's a fraction between 0 and 1. The numerator is cache read tokens for the session, and the denominator is all input tokens this session: cache reads, cache writes, and uncached input together. A value of `0.91` means 91% of input tokens were read from cache; multiply by 100 to display a percent. While all three counts are zero, the field is `null`. It covers the main conversation only and needs Claude Code v2.1.251 or later.